**Briefing: Pyvar Portfolio Analytics in the Claude marketplace**

*What it is.* Pyvar Portfolio Analytics is a plugin in the Claude marketplace that supplies 50 functions for analysing investment portfolios. It appears under two category labels, Finance and Finances, and its marketplace page carries an "Add to Claude" button.

*What it contains.* One item comes with the plugin, and the marketplace labels it a skill. The skill's name is `pyvar-portfolio-analytics`, the plugin's name in lowercase with hyphens. Its description begins: "Run pyvar's 50 portfolio-analytics functions on the live pyvar.com API". The functions therefore belong to pyvar, and the skill is the means of running them against the API at pyvar.com. The count of 50 refers to functions, not to skills.

*Developer tier.* The marketplace shows the plugin's developer tier as "Verified". It explains the label this way: "Verified plugins come from developers whose identity Anthropic has verified." That wording concerns who the developer is, so the label should be read as a statement about identity.

*Key details*

| Item | Value |
|---|---|
| Plugin | Pyvar Portfolio Analytics |
| Categories | Finance, Finances |
| Number of functions | 50 |
| Included skill | `pyvar-portfolio-analytics` |
| Where the functions run | The live pyvar.com API |
| Developer tier | Verified |